**An early shutdown can leave the attacker alone on the tunnel**

An engineer who discovers a breach may want to take the tunnel stack down at once. On a Claude Enterprise MCP tunnel that is not yet archived, doing so removes the organization's own client, and the sole remaining connection could be the attacker's tunnel client. The engineer therefore waits for the Owner to archive the tunnel, then acts without delay. Any calls in progress are cut by the stop commands.